**Worked example: bringing on new contractors with the Wingspan plugin for Claude**

Suppose a company pays its contractors through Wingspan and has installed the Wingspan plugin for Claude. An operations manager wants to add several people and then see whose paperwork is missing. Three of the plugin's components match the three stages of this job.

**Stage one: seeing who is already there.** The manager asks, "who do we pay". That question is one the finding-contractors component is meant for. The component finds, filters and inspects the contractors a company pays through Wingspan. It also covers who still has onboarding paperwork outstanding and which licenses contractors share.

**Stage two: adding people.** With a list of names, the manager says, "onboard these people". The onboarding-contractors component is meant for this wording, as it is for "add these contractors" and "invite [name] to Wingspan". It performs three actions: it adds the contractors to Wingspan, assigns them to an engagement and sends their invites. The engagement is described as an existing one, so the assignment is to something already set up.

**Stage three: following up on one requirement.** Later the manager wants to know who has yet to complete one item, the W-9. For this the manager runs the component called outstanding and gives it the requirement's name. It lists the contractors for whom that single onboarding requirement is still outstanding. A certificate of insurance and a background check are other examples of requirements that can be named.

Stages one and three both touch unfinished paperwork. The difference is scope: finding-contractors treats it as one part of inspecting contractors, while outstanding works from one named requirement.